**Okay, probably a silly one. I saved "Claude Opus 4.8" from the Models API into my database as the model to call later. Did I grab the wrong field?**

Yes, that string is the `display_name`, the label meant for people to read. Requests use the `id`. A Claude Models API record gives you both as separate fields, shown here with the Python SDK:

```python
m = client.models.retrieve("claude-opus-4-8")
m.id             # "claude-opus-4-8"
m.display_name   # "Claude Opus 4.8"
```

Store `m.id` for making calls, and keep `m.display_name` for menus, reports or logs. Don't try to repair the saved rows by lowercasing the name and adding hyphens. Model IDs should never be constructed, and an incorrect ID causes an API error.